**Four ways forward after a sparse legal search**

A sparse result from a legal research tool leaves the user four choices: widen the query, switch to another research tool, go to the web, or mark the point as unverified and stop there. The web route carries a condition, since its results are tagged `[web search — verify]` and should be checked against a primary source before anyone relies on them. Before offering these choices, Claude states how many results came back and from which tool. The procedure is written into the `vendor-agreement-review` skill in Anthropic's claude-for-legal repository.